A furniture importer waits 120 days for overseas containers and 10 days for local cushions, and she wants to know how much slack to allow on each. The inventory-planner skill in Anthropic's small-business plugin compares days of cover (how long stock will last) against lead time plus a safety buffer:

```
buffer = min(30, max(7, lead_time_days ÷ 2))
```

The buffer is 7 days or half the lead time, whichever is larger, because long lead times need proportionally more room. It is capped at 30 days. Her cushions get 7 days, and a 40-day supplier would get 20.

The cap matters on slow imports. Her 120-day lead time would otherwise produce a 60-day buffer, but it gets 30. The skill holds that past 30 days the right answer is ordering more often, not ordering more.